**`output_config={"effort": ...}` with thinking and tools (Claude Sonnet 5.5)**

The `effort` value in `output_config` controls how hard Claude Sonnet 5.5 thinks on a Claude API request. `"high"` is the default. `"low"` and `"medium"` give up depth in exchange for speed and cost, while `"xhigh"` and `"max"` are meant for the hardest problems. Current models have no thinking token budget, although thinking tokens count toward `max_tokens`. These Python SDK arguments accompany a request that uses tools:

```python
thinking={"type": "adaptive", "display": "summarized"},
output_config={"effort": "medium"},
```